**Account types and the connector sign-up dialog box**

Sign-up from your connector (beta) skips its **Continue with Claude** dialog box for certain accounts:

- Someone who already has the connector and has finished signing in to your product. Removing and re-adding the connector brings the box back.
- Someone in a Claude Enterprise organization.
- Someone adding the connector for an entire Team organization. Members get the box on their first connection.
- Members whose sign-in to the connector is managed by an admin.

One exception applies: the connector's test page on claude.ai can show the box to Enterprise accounts as well.